A parser reads the first content block, expects the answer, and finds reasoning instead, although the request never asked for thinking. This is normal on Claude 5 and later models and Claude Mythos Preview. The fix is to select blocks by `type`, and to leave room for reasoning in `max_tokens` (Java and PHP SDKs: `maxTokens`; C# and Go SDKs: `MaxTokens`). The cause is the Claude API default for those models: leaving out the `thinking` parameter, which C# and Go spell `Thinking`, keeps thinking on, so `thinking` blocks may come first.